Between service calls, an HVAC company owner has a few minutes for setup. He wants to see what Claude took from his website before it is saved, and he has no patience for pages of notes.

Anthropic's Small Business plugin addresses both wishes in its onboarding skill, smb-onboard. The skill tells Claude always to show its findings before storing anything and to keep them short, because a wall of extracted facts is worse than the interview it was meant to replace. Its sample message reads:

```
Read your site. Looks like: commercial HVAC repair and maintenance, Denver
metro, same-day service is a big deal to you — it's on every page. Found a
deep green and a slab serif in your branding.

Anything off, or should I use that for your reports too?
```